**One setup, two AWS regions: `us-east-1` and `us-east-2`**

A team preparing Enterprise Frontier Safeguards (EFS, in beta) on Claude Platform on AWS meets two region recommendations. They refer to different resources.

The first concerns the Amazon S3 bucket that serves as customer-owned storage. Its cloud account and region are chosen before setup begins. The region must be one of the supported AWS regions, and Anthropic recommends `us-east-1`. This is also the moment to look at resource control policies (RCPs): where an AWS organization uses them to block outside accounts, an exception for Anthropic's AWS account should be requested early.

The second concerns the workspace. EFS should get a new workspace, however many the organization already has, and that workspace has an **AWS region** setting. Anthropic recommends `us-east-2` for it to avoid network transfer costs. The value isn't mandatory, but whatever is picked stays fixed, because the region can't be changed later. An attached customer-managed key is permanent as well, and choices of this kind are why planning comes before setup.

Regions matter for cost. Anthropic charges nothing for EFS, while the cloud provider bills for storage, reads, writes and key operations, plus network transfer where it applies. Anthropic reads from and writes to the bucket from its own regions, and that can influence the transfer part of the bill.

For an organization with no Legacy Zero Data Retention arrangement, the workspace is created first, on the Workspaces page (https://platform.claude.com/settings/workspaces), with the **Enterprise Frontier Safeguards** card unselected. The card depends on the bucket, which is added afterward. Until EFS is turned on, the workspace should receive no requests.